**Fields of a `models` entry in the Claude apps gateway**

An entry in the `models` block of `gateway.yaml` has an `id` and an `upstream_model` map, and can carry a `label` and an optional `description` that appears in clients that surface it. `upstream_model` gives the model's ID on each upstream, or inference provider:

```yaml
models:
  - id: claude-opus-4-8
    label: Claude Opus 4.8
    upstream_model:
      anthropic: claude-opus-4-8
      bedrock: us.anthropic.claude-opus-4-8
      foundry: your-opus-deployment-name
```

The `bedrock` value may instead be an inference-profile ARN. Every key must equal the `name` of a configured upstream, which defaults to the provider name. An unmatched key fails boot, so drop the lines for unused providers.